**Q: New here. Are "extended thinking" and "adaptive thinking" two names for the same Claude feature?**

A: They are different modes, and the difference is who decides how much thinking happens.

With adaptive thinking, the model itself decides how much to think, and you steer that decision with the effort parameter. This is the mode on Claude Opus 5.6, Claude Sonnet 5.6, and Claude Fable 5.2, where it is always on, and Claude Haiku 5.5 offers it too.

Extended thinking is the manual mode found on earlier Claude models, in which you set the thinking budget yourself through `budget_tokens`. A tutorial that sets `budget_tokens` is describing extended thinking; on Claude Opus 5.6, effort is the control for thinking depth.